**Q: `GET /users/me` in PagerDuty: any restrictions? Same question for sessions.**

Both have one. According to the pagerduty-api skill in Anthropic's claude-tag-plugins repository, `GET /users/me` returns the current user and works only with user-token auth. `GET` and `DELETE` on `/users/{id}/sessions` handle a user's active browser and app sessions, and that is an admin operation.

For looking people up in general, `GET /users` lists users. Its `query` parameter matches name or email, `team_ids[]` filters by team, and `include[]` takes `contact_methods`, `notification_rules`, `teams` or `subdomains`.